A beekeeping cooperative wants a small Go program that turns hive-inspection notes into readable summaries. Petra has a terminal open but isn't sure which address to download, or whether her source file should name the same one.

The Anthropic Go SDK is the library for calling the Claude API from Go, and it has a single module path: `github.com/anthropics/anthropic-sdk-go/v2`. Petra uses that string twice, with the `/v2` ending both times. Following the Claude API quickstart, she makes a folder, initializes a module, and fetches the SDK:

```bash
mkdir claude-quickstart && cd claude-quickstart
go mod init claude-quickstart
go get github.com/anthropics/anthropic-sdk-go/v2
```

The identical path then goes in the `import` block of `main.go`:

```go
package main

import (
	"context"
	"fmt"
	"log"

	"github.com/anthropics/anthropic-sdk-go/v2"
)
```

Code in that file refers to the package as `anthropic`, as in `anthropic.NewClient()`.